**Decision Guide: Is Atlassian Teamwork Graph CLI the Right Plugin for You?**

The Claude marketplace lists Atlassian Teamwork Graph CLI as `atlassian-twg-cli`. Atlassian calls it an agent-first interface to a user's entire work context, built specifically for coding agents such as Claude Code. Two questions help decide whether to install it.

**Where do you use Claude Code?**

| Environment | Plugin to install |
|---|---|
| Terminal | Atlassian Teamwork Graph CLI |
| Desktop | Atlassian Teamwork Graph CLI |
| Browser | Atlassian Rovo MCP plugin |

Teamwork Graph CLI is intended for the terminal and desktop forms of Claude Code. For anyone working in the browser, the plugin's own listing names the Atlassian Rovo MCP plugin as the one to install instead.

**Do you want to handle Atlassian work without leaving your coding session?**

The plugin's stated purpose is to let you work across the Atlassian ecosystem in natural language, without switching tools. It is a candidate if you regularly need to do any of the following while coding:

- draft a Jira issue from a pull request
- look up Confluence documentation related to what you are working on
- get a summary of your week's work
- surface risks and dependencies
- link issues to epics

A developer who runs Claude Code in a terminal and performs these tasks matches the audience the plugin was built for. A developer with the same tasks who uses Claude Code in a browser is pointed to the Rovo MCP plugin.